**Which option comes after the profile icon when updating Claude for Android?**

*Question:* So I'm trying to update Claude on my Android because some new stuff isn't appearing. I got as far as opening the Play Store and tapping my little profile icon up in the top right corner, and now I'm staring at it with no idea what to pick. Which one?

*Answer:* Pick "Manage apps & device." That is the option to tap right after the profile icon in the Google Play Store app when you update Claude for Android manually. Next, find Updates available and tap "See details," and then tap "Update" beside Claude for Android.